Neha Lim's colleague had a higher personal cap after an automatic approval, and later the cap dropped back without anyone editing it. The spend limit's `auto_raise` field in the Claude API explains this. It is read-only, and only a Claude Enterprise member's per-user limit can have one; other limits show `null`. The raise is set when the member's spend limit increase request is approved automatically under the organization's auto-approval setting.

While the raise is in place, `auto_raise` includes an `expires_at` time, and Anthropic reverts the limit some time after that moment. A monitoring script should therefore not treat a still-raised limit right after `expires_at` as an error, and it cannot create a raise by writing to the field.